**Will the C# async tool loop program run on my older .NET install?**

*My laptop has .NET 8 and an Anthropic SDK I installed some time ago. I figured that's enough for the Claude async tool loop program. Anything else missing?*

That setup needs upgrading. The C# version of Anthropic's async tool loop program requires .NET 9 or later, so .NET 8 falls short. You also need the latest version of the SDK, whichever language you pick, so check the one you installed earlier.

The last requirement is a credential that the SDK can find. On your own computer, signing in with the CLI gives you one, and Claude Platform offers other credentials too. The .NET requirement applies to the C# program only.